**Can Claude Code telemetry tell me which repo the spend came from?**

*Six of our teams send Claude Code data to a single OpenTelemetry collector, and right now I can't tell which codebase is driving usage. Is there a switch for that?*

There is, on Claude Code v2.1.269 or later. Turn on repository tagging in the environment where telemetry is enabled:

```bash
export CLAUDE_CODE_ENABLE_TELEMETRY=1
export OTEL_METRICS_INCLUDE_REPOSITORY=true
```

Claude Code then labels both its OpenTelemetry metrics and its events with the identity of the repository the session runs in, using attributes whose keys start with `vcs.`. Your shared collector can group usage per repository from those keys. The setting is off by default. These attributes go only to the exporters you configure; Anthropic's own telemetry leaves out every `vcs.*` key.